**Questions and answers: the redacted `managed_settings.settings` attribute in Claude Code**

These answers cover the attribute that `OTEL_LOG_MANAGED_SETTINGS=1` adds to the OpenTelemetry event `claude_code.managed_settings_resolved` in Claude Code v2.1.274 or later. It is a JSON string of the resolved managed settings with values redacted.

*Can I count the permission rules a machine received?*
Yes, as long as the value wasn't truncated. A list keeps its length, and each entry is redacted individually.

*Why does one rule read `Read([REDACTED])` while another reads only `"[REDACTED]"`?*
For `permissions.allow`, `permissions.deny`, and `permissions.ask`, the tool name survives in two cases: the tool is built into the running version of Claude Code, or the rule is an `mcp__` reference such as `mcp__jira__create_issue`. Every other rule is hidden entirely.

*What shows for hooks?*
Fixed-option and numeric fields, for example `type` and `timeout`. Each command, URL, `matcher`, and `if` condition is replaced with `"[REDACTED]"`.

*Are environment variable names and plugin IDs visible?*
They are, because the entry names of maps are exported as-is. The `env` values themselves are redacted.

*Why is `vimInsertModeRemaps` a single `"[REDACTED]"`?*
The settings schema doesn't type its entries, and any such setting collapses to one placeholder. `sandbox.ignoreViolations` gets its own treatment: it becomes a list of its path lists, with the command patterns dropped.

*Why does my JSON parser reject some values?*
Claude Code cuts the string at 8 KB of UTF-8, and what remains isn't valid JSON. Check `managed_settings.settings_truncated` first. It accompanies `managed_settings.settings` whenever that attribute is present, is a Boolean rather than a string, and is `true` for a cut value and `false` otherwise.